**When the S&P Global funding-digest skill finds competitors, do all of them go into the digest's company list?**

No, they are screened first. The funding-digest skill expands a sector using only seed companies that resolved and are operating:

```
get_competitors_from_identifiers(identifiers=[resolved_seeds], competitor_source="all")
```

The new names are then validated:

```
get_info_from_identifiers(identifiers=[new_competitors])
```

The skill applies the same triage it used for the seeds, filters for a `simple_industry` that matches the target sector, and drops any unresolved names or subsidiaries. What remains joins the sector's company universe.